To see prompt cache statistics for your main Claude Code conversation in the terminal, the `/usage` command prints them on the line labeled `Prompt cache (main)`. A status line script gets the same data in the `prompt_cache` object (v2.1.251 or later). Short status lines typically show one or two of its fields, and the most direct summaries of cache state are `warm` and `hit_ratio`.

```bash
jq -r '.prompt_cache.hit_ratio // empty'
```